**Q: If a machine in our data isn't on the drawing, the Claude for Manufacturing floor setup flags it rather than silently dropping it, right?**

Yes. After the per-zone tables, the `daily-production-report` skill has Claude report three things for the whole drawing. The first is drawing labels with no plausible asset, for example "Bandsaw: no asset by that name in the data". The second covers your case, assets in the data that no label matched, as in "HAAS-UMC-01 has no machine on the drawing". Third come the unlabeled shapes, with a question about whether any is a machine. The two mismatch lists are never empty by omission: if both are empty, Claude says so rather than leaving them out.